**Policy: the organization-wide switch for plugins and skills**

Policy, in Organization settings of a Claude Team or Enterprise organization, holds a switch that turns plugins and skills off for every member. An Owner turns the switch off to disable them and turns the same switch back on to restore them. Policy is a tab when Organization settings lists a Plugins & skills or Skills page; otherwise it is a page under Library. Turning the switch off may cause Claude Desktop to remove synced plugins and skills from members' computers, and changes that members made to them don't return afterward.